**Reporting which file capability a tool call was missing**

When your MCP server refuses to run a tool because the call from Claude didn't declare the file support that the tool needs, the refusal has to say what was missing. For a missing `upload` in the experimental files extension, the value looks like this:

```json
{
  "extensions": { "io.modelcontextprotocol/files": { "upload": {} } }
}
```

Use HTTP status `400` and a JSON body if the call is of MCP revision 2026-07-28. The error code is `-32021`, and the value above goes in the error's `data.requiredCapabilities` field.